**I've been archiving agents and sessions with the Managed Agents API, so I assume getting rid of an uploaded file means POSTing to some archive route too?**

Files work differently. The Claude Files API removes a file through DeleteFile, which is a plain HTTP `DELETE` on the file's own path:

```
DELETE /v1/files/{file_id}
```

The five Files API operations are upload, list, get metadata, download and delete, and archiving is not among them. To confirm that you have the right ID first, send `GET` to the same path, which runs GetFile and returns the metadata, or call `GET /v1/files` to list your files. Unlike the Managed Agents calls you are used to, this one needs no `anthropic-beta` header, because the Files API is out of beta.